Kwame, an IT support specialist, wants to check how a Bundle is attached to his team's help desk channel. He has the Slack channel's identifier at hand and plans to paste it into the last segment of the request URL, assuming the "target" means the channel itself.

That value is the wrong one. In Get Bundle Target, a beta Claude Tag endpoint of the Claude API, the path is `GET /v1/organizations/claude_tag/bundles/{bundle_id}/targets/{target_id}`. The `target_id` path parameter is a string holding the identifier of the Bundle Target, the record of one Bundle attached to one Slack channel or workspace. It starts with `btgt_`, and it is never the identifier of the channel or the workspace.

Kwame can get the correct `btgt_` value from List Bundle Targets. The channel's identifier shows up in the response instead, as `slack_channel_id` for a channel target.